A student has just cloned the anthropics/terraform-provider-anthropic repository, found a sample he likes, and wants to know what to type to make it real. Running an example for the Anthropic Terraform provider takes a few steps. He first sets up a credential suited to the example; the Claude Managed Agents `quickstart`, for instance, needs an API key or profile for the target workspace. Then he runs:

```bash
cd examples/managed-agents/quickstart
export TF_VAR_organization_id="<organization ID>" # `ant auth status` shows it
terraform init
terraform apply
```

The `cd` line selects the example, and the export passes in his organization ID. `terraform init` installs the provider from the Terraform Registry for a configuration that uses `source = "anthropics/anthropic"`, and `terraform apply` creates the resources. One example departs from this: `bedrock` takes `aws_account_id`, `aws_region`, and `agent_role_arn` instead of `organization_id`.